**Q: New to this. I want to try the Claude Tag API with plain cURL before touching an SDK. Which headers go on the request?**

Three headers belong on every request to the Claude Tag API (beta, Claude Enterprise organizations only): `x-api-key` with your Enterprise Admin API key, `anthropic-version` set to `2026-10-21`, and `anthropic-beta` set to `experimental-claude-tag-2026-10-21`. With the key stored in `ANTHROPIC_API_KEY`, the flags are:

```
-H "x-api-key: $ANTHROPIC_API_KEY" \
-H "anthropic-version: 2026-10-21" \
-H "anthropic-beta: experimental-claude-tag-2026-10-21"
```

A fourth header is conditional. Whenever the request carries a JSON body, add:

```
-H "content-type: application/json"
```